**Q: I ran `ant apply .` for the webhook sandbox demo in claude-quickstarts. Where do I find the environment's ID, and how do I get a key for it?**

`ant apply` writes the IDs to `claude-lock.json`, where each resource is looked up by the file that declares it. The environment is declared in `environments/webhook-demo.yaml`, so from `managed-agents/self-hosted-sandboxes/webhook-demo/` this prints its `env_...` ID:

```sh
jq -r '.resources["./environments/webhook-demo.yaml"].id' claude-lock.json
```

The agent's ID comes out the same way, using `./agents/webhook-demo.md` as the key. The environment key is minted separately in the Console: open Environments, select that environment, and go to Keys. The Vercel deploy then takes both values as `ANTHROPIC_ENVIRONMENT_ID` and `ANTHROPIC_ENVIRONMENT_KEY`.